The Cyber Verification Program, one of Anthropic's verification programs, requires data retention to be turned on for a Claude Console workspace before the workspace qualifies. An organization Admin enables data retention in the workspace under Manage, then Privacy controls, and afterwards selects "Rerun." The program applies automatically to workspaces that meet its requirements and shows Active for the workspace once it qualifies.